**Questions and answers: what public benchmarks can and cannot show**

*Does Anthropic consider public benchmarks useless?*
No. Its article "How to evaluate new models" calls them a useful starting place for understanding model capabilities. The limitation it identifies is that benchmark margins alone can't tell the whole story at today's capability levels.

*Why are margins less informative now?*
Advanced models are starting to saturate many benchmarks. Anthropic's example is a subset of SWE-bench Pro, where Claude Fable 5.2 solved 93% of tasks and Claude Opus 5.5 solved 89.9%.

*Does a small gap always reflect a real difference?*
Not always. Anthropic says that small gaps sometimes come from infrastructure noise and not from performance.

*What do public finance benchmarks leave out?*
They usually give the model the source text and then test a sub-skill or a final number, according to the article. Alex Wang, Applied AI at the financial AI platform Rogo, said finance expects more of its people: "Judgment in finance is exercised even before the core analysis begins, from determining the appropriate sources, whether filings, transcripts or market data, to reconciling the nuances specific to each company or transaction."

*What about a firm's own systems?*
Frank Corrao, Head of Central Equity Quant Research Engineering at the hedge fund Walleye Capital, said: "Public benchmarks can't tell us much here, because they don't run against our data, our code, or our conventions." Walleye builds evals on the kind of tasks its researchers handle, from routine data analysis through alpha modeling and portfolio optimization. The agent being tested works in a real checkout of the firm's code and has access to real market data.